A platform engineer lets several internal teams plug their own functions and external servers into one shared assistant. When a token count fails after a team adds something, she wants the ticket routed to whoever owns integrations.

On the Claude API's beta `POST /v1/messages/count_tokens` endpoint, those additions travel in the `tools` array and the `mcp_servers` array, which lists the MCP servers for the request and holds at most 20 items. The endpoint can return five related codes in `error.details.error_code`. With HTTP status 400 come `available_tools_limit_exceeded`, `tool_name_conflict`, `tool_reference_unresolved` and `mcp_server_name_invalid`. With HTTP status 403 comes `organization_mcp_servers_disabled`.

Her routing rule matches on those five strings. Matching on the status would not work: other codes of this endpoint also use 400, and `organization_media_urls_disabled` also uses 403.